Completing a Leveraged Buyout (LBO) template in Excel involves entering formulas, checking that the calculations hold, and formatting the workbook to a professional standard. Such models are used in private equity transactions, deal materials and investment committee presentations. Anthropic publishes a skill for this work whose formatting standards are described as adapting to any template structure. It is called lbo-model, and it sits under the model-builder agent plugin in the GitHub repository anthropics/financial-services.